Self-service enablement of the Compliance API extends to Claude Enterprise organizations and to eligible standalone Claude Console organizations, so some standalone organizations fall outside it. For a Claude Console organization on the Claude API, possible signs are a page-not-found error on the **Compliance** page or a missing **Compliance API** section. First confirm the admin role and the absence of a parent organization. If both hold, the organization might be ineligible and should contact its account team or Anthropic support.